**Surely an activity type in the Compliance API is either account-level or copied to orgs, never both. Can I model it as one enum?**

Two separate flags fit better, since the categories overlap. Account-level activities in the Activity Feed belong to a member's account, have a `null` `organization_id`, and are recorded only for members on domains the parent organization has verified. Copied types get an extra record in linked organizations.

| Type | Account-level | Copied |
| --- | --- | --- |
| `magic_link_login_succeeded` | Yes | Yes |
| `social_login_succeeded` | Yes | Yes |
| `user_logged_out` | Yes | Yes |
| `sso_login_succeeded` | No | Yes |
| `sso_login_failed` | No | Yes |

No `sso_login_*` type is account-level, although the two SSO types above are copied.